While tidying the code for a museum's visitor assistant, a developer removes the list of function descriptions from the second request to Claude. The function has already run by then, she reasons, so describing it again looks redundant.

She should put it back. When a server sends tool results to Claude on Amazon Bedrock, including the original tool schemas is crucial. A tool schema is the description that tells Claude what a tool does. The conversation history still contains references to the tool, and without the schemas Claude would be confused by those references and would not understand what a tool such as `get_current_datetime` actually does.

The Python example in Claude Academy's Amazon Bedrock course passes the schema again in the final call, using the course's `chat` helper:

```python
text, parts = chat(messages, tools=[get_current_datetime_schema])
```